The single-workspace synchronous inference policy for Claude Platform on AWS is a minimal IAM policy with one `Allow` statement. It lists five actions and sets `Resource` to the workspace ARN. It assumes that the principal authenticates with AWS SigV4, so the API key action `CallWithBearerToken` is absent.

```json
{
  "Version": "2012-10-17",
  "Statement": [
    {
      "Effect": "Allow",
      "Action": [
        "aws-external-anthropic:CreateInference",
        "aws-external-anthropic:CountTokens",
        "aws-external-anthropic:GetModel",
        "aws-external-anthropic:ListModels",
        "aws-external-anthropic:GetWorkspace"
      ],
      "Resource": "arn:aws:aws-external-anthropic:us-west-2:123456789012:workspace/wrkspc_01AbCdEf23GhIj"
    }
  ]
}
```